A farm-equipment dealer runs a C# quoting backend and a Ruby service portal. In both, Claude writes long repair estimates into a tool, and staff see nothing until the whole estimate is done.

The Claude API buffers each tool parameter by default, and eager input streaming turns that off per tool on streamed requests. In the Go, Java, Ruby, C# and PHP SDKs it is a field on the tool param type, spelled according to the language: `EagerInputStreaming`, `.eagerInputStreaming(true)`, `'eagerInputStreaming' => true` or `eager_input_streaming:`. A Ruby `BaseTool` declares it this way:

```ruby
tool_options eager_input_streaming: true
```

The field is ignored on non-streaming requests and is not valid on server tools such as `web_search`. Once it is on, the API does not validate the input, and Ruby's `BaseTool` lets a missing required field through, so the portal validates inside `run` or leaves the option off for that tool.